Twice in one night, the duty engineer at a concert ticketing site was paged for the same flagged case from Anthropic. The alert script fires on every record that its poll returns.

Repeats are expected from the Safety Cases API, a beta piece of the Compliance API. When a job lists Safety Cases with `updated_at[gte]`, the results include some that are slightly older than the time sent. A Safety Case also comes back when it closes or when it gets a Safety Notice, a message from Anthropic. Safety Notice results can repeat too.

The fix is to key stored records on `id`. For a Safety Case such as `rvc_01Hq3Zt8KpWv5NcR2yLbXs7D`, the script updates its existing copy when the `id` is known and treats only an unseen `id` as new. Safety Notices get matched by `id` in the same manner.